Seven days free, then a price of $10/month: those are the terms for eligible new customers who want to audit their own website with one Claude marketplace plugin. The 7-day trial asks for a payment method, and nothing is charged before the trial is over. The offer applies only to new customers who are eligible. These terms belong to the Website Auditor subscription, which the Website Auditor plugin needs for audits of your own site.